Amara, a platform engineer, needs to try a different request header against her team's Model Context Protocol (MCP) server. Her habit is to copy `mcp.json`, edit the header, run the test and delete the copy, out of fear of losing the saved timeouts and sign-in settings.

The copy is unnecessary with the MCP Inspector CLI. When the server comes from a file, its per-server settings apply to the connection: headers, timeouts, OAuth, protocol era and roots. They are resolved exactly as the Inspector's TUI (terminal interface) and web client resolve them.

```bash
mcp-inspector --cli --config ./mcp.json --server myserver --method tools/list
```

Adding a `--header` flag to this command overrides the file's headers for that run only, and leaves the file's timeouts and OAuth in place.